**Question:** I've got a script reading the Compliance API Activity Feed, and I'd like it to alert me whenever somebody touches the Compliance API toggle in Claude Console. Is there an event for that? I assumed nothing gets logged once it's off.

**Answer:** There is one: watch for `org_compliance_api_settings_updated`. Claude Console records this activity in the Activity Feed both when the Compliance API is turned off and when it's turned back on, and it shows who changed the setting and when. Your assumption holds for most activity, which isn't recorded while the Compliance API is off. The settings change is an exception, so the disable itself is captured. Access Transparency events are also an exception and continue to be recorded during the off period.